The task budgets beta has a core of six models that every supporting platform covers: Claude Opus 5.5, Claude Opus 5, Claude Opus 4.8, Claude Sonnet 5.6, Claude Sonnet 5.5 and Claude Haiku 5.5. A task budget is an advisory token total for an agentic loop, set in the Messages API. The six work with it on the Claude API, Claude Platform on AWS, both Claude Models on Google Cloud offerings and both Microsoft Foundry hostings. On Foundry (hosted on Azure) they are the only supported models, which makes that list the shortest.